A batch in which every request shows `succeeded` can still contain structured-output failures when the model is Claude Opus 5.6 or Claude Sonnet 5.6. Direct calls have the same gap: a `try`/`except` around the call sees no API error from the Claude SDKs, and the SDKs do not resend the request on their own. Output that never matched its JSON schema shows up in the response's stop reason field instead, so each result needs to be inspected for `stop_reason: "schema_enforcement_failed"`.